`CLAUDE_CODE_FORCE_SESSION_PERSISTENCE=1`, set when you start an interactive Claude Code session inside another session, makes that new session appear in the session picker, the list that `claude --resume` opens. Without it, such a session isn't listed in terminals you opened yourself. Sessions in a tmux server that Claude started already appear in the picker.